Seeing whether Claude is still busy in a Slack channel thread, and interrupting it, both rely on Slack's own controls. The native Working indicator remains visible until Claude finishes, and the native Stop button interrupts the task. These two controls, along with a thread title, were added to Claude's channel threads as a Claude Tag change in Claude Code 2.1.280.